Viewing Claude activity in an existing observability platform does not mean adopting a new one. Messages API calls, the tool uses that occur along the way, and sessions run with Managed Agents can all be recorded as traces and read in the monitoring tool that is already in place. Either the Claude API or the Anthropic SDK can produce those records, and the standard behind them is OpenTelemetry, often abbreviated OTel.